**Which KitScout Skill Fits the Request?**

The KitScout plugin on the Claude Marketplace ships with three skills, before-you-build, check-my-stack and find-agent-tools, alongside a connector called Kitscout that connects to mcp.kitscout.dev. Each skill answers a different kind of request, so the choice depends on what the user is trying to do.

*Is the user about to create or automate something new?* That situation belongs to before-you-build. It is meant for the moment before code is written, when someone asks for an app, program, bot, script, pipeline or integration. Typical openings include "make a program that..." and "how do I automate...".

*Is the user choosing or adding a tool?* Then find-agent-tools applies. Three triggers are named for it. The user may ask which tool, MCP server, Agent Skill or Claude Code plugin to use for a product or task. The user may want to connect an app to their agent. Or the user may be about to install a tool found on the web.

*Is the user asking about tools that are already installed?* The check-my-stack skill handles this case. It examines the user's installed agent tools, meaning MCP servers and Claude Code plugins, and identifies which ones fail to connect on that machine or are archived, deprecated, renamed, abandoned or down. It then suggests replacements.

The dividing line between the last two skills is installation: find-agent-tools concerns tools a user is considering, while check-my-stack concerns tools already on the user's machine.